**When a Common Room action category isn't allowed**

Settings > OAuth clients > Allowed actions is where a workspace admin in Common Room can permit a category of action that is currently not allowed. Until it is permitted, Claude is instructed to go no further with that action. The same instruction asks for a single recommended destination with the reason behind it. Both rules belong to the contact-actions skill in the anthropics/knowledge-work-plugins repository.